An engineer coordinating a group of agents noticed that one of them went quiet without any message reaching her, and she wants to know when the idle alert is skipped on purpose.

In the multi-agent-swarm plugin for Claude Code, the hook script `hooks/agent-stop-notification.sh` notifies the coordinator when an agent becomes idle. Two early checks make it exit with status 0 and send nothing. The first applies when the settings file `.claude/multi-agent-swarm.local.md` does not exist, meaning no swarm is active. The second applies when the file's `enabled` field is anything other than `true`.

```bash
SWARM_STATE_FILE=".claude/multi-agent-swarm.local.md"

if [[ ! -f "$SWARM_STATE_FILE" ]]; then
  exit 0
fi

# ENABLED is read from the frontmatter
if [[ "$ENABLED" != "true" ]]; then
  exit 0
fi
```

She should confirm that the file exists and that it contains `enabled: true`.